# Claude model support in the Anthropic Go SDK, May 2025 to April 2026

The Anthropic Go SDK (anthropic-sdk-go) is the Go client library for the Claude API. New Claude models reached it through ordinary version releases, often together with the features launched alongside them.

The Claude 4 models came first in the 1.x line. Versions 1.1.0 and 1.2.0, both dated 2025-05-22, added them along with the Files API, the code execution tool and the MCP connector. Web search was already present, having arrived in 0.2.0-beta.4 on 2025-05-18.

On 2025-08-05, version 1.7.0 added `claude-opus-4-1-20250805` and removed older deprecated models in the same release. Claude Sonnet 4.5 followed in 1.13.0 on 2025-09-29. Version 1.19.0, released 2025-11-24, was a larger step: besides Claude Opus 4.5, it added Effort, advanced tool use features, autocompaction and Computer Use v5.

February 2026 brought three releases within two weeks. Version 1.21.0 (2026-02-05) released Claude Opus 4.6 together with adaptive thinking. Two days later, 1.22.0 (2026-02-07) enabled fast mode in `claude-opus-4-6`. Version 1.23.0 (2026-02-17) released `claude-sonnet-4-6`. The thinking display setting became generally available a month after that, in 1.27.0 (2026-03-16), and 1.31.0 (2026-04-07) added support for `claude-mythos-preview`.

A model and its related features did not always share a version number. Claude Opus 4.6 shows this clearly: the model dates from 1.21.0, its fast mode from 1.22.0. A Go project that wants both should treat 1.22.0 as the relevant release.